**I added a route for my MCP endpoint. The admin page on the same port stays private, correct?** MCP tunnel, Claude Enterprise.

No. A route in an MCP tunnel exposes each path on its internal host and port, so the admin page is reachable through the route just as the MCP endpoint is. Require authentication on every path served there. The exceptions are narrow: OAuth metadata, token, and registration endpoints can stay open on the route's port if they must work without authentication. Anything else that has to run unauthenticated should be moved to a port that has no route. For your admin page, that means either putting a sign-in in front of it or serving it from an unrouted port.